**The `.card` rule for an MCP App in Claude**

`.card` is an example CSS class that styles a card inside an MCP App, one of the interactive interfaces that appear in Claude's conversations. All four of its values are style variables from the host client. It uses the secondary background, the primary border color, the regular border width, and the medium radius.

```css
.card {
  background: var(--color-background-secondary);
  border-color: var(--color-border-primary);
  border-width: var(--border-width-regular);
  border-radius: var(--border-radius-md);
}
```